The complete text of an agent's reply in Claude Managed Agents (beta) comes from the buffered `agent.message`, so code that saves or acts on a reply should read that event. A preview assembled from streamed fragments can be cut short: under load the server might stop sending fragments for an event, leaving only an unbroken opening portion. Those fragments are event deltas, a best-effort feature. This Python excerpt takes its text from the buffered event:

```python
for event in stream:
    if event.type == "agent.message":
        for block in event.content:
            if block.type == "text":
                print(block.text, end="")
```